A reporter writing about technology in small churches needs a quotation that explains why a congregation with a hardworking pastor still struggles to be heard during the week. She wants the staffing and time problem stated in numbers.

Michael Whittle, Founder and CEO of Pulpit AI, describes it this way in Anthropic's case study of his company: "The average church has about 100 people, with just one pastor and an admin on staff. Pastors spend 30 hours a week preaching to 100 people, but lack the means to extend that message's reach."

These figures are Whittle's description, so the reporter should attribute them to him. They frame the problem that Pulpit AI addresses by letting pastors upload a sermon and receive 20+ pieces of content from it.